Once a PDF or text document sits in Claude Files API storage, a message needs a way to say which stored file it means. A small dictionary in the message's content list does this, shown in Python with Anthropic SDK 0.124.0 or later:

```python
import anthropic
from pathlib import Path

client = anthropic.Anthropic()
uploaded = client.files.upload(file=Path("minutes.pdf"))
content = [
    {"type": "text", "text": "List the decisions made."},
    {"type": "document", "source": {"type": "file", "file_id": uploaded.id}},
]
```

Adding `"title": "Q4 Report"` or `"citations": {"enabled": True}` (to switch citations on) is optional. The second item is a Messages API `document` block with a `file` source.